October 8, 2026 is the dividing date for what happens to a spreadsheet or document once the conversation that delivered it is gone. Anything Claude handed over before then may remain. From that date on, almost every such file is removed along with its conversation, also when the retention period triggers the deletion, except where another conversation or project in the organization uses it. This rule applies to files Claude gives members in Chat and Cowork unified, the new unified Claude experience for Enterprise plans.